**The `file` image source type**

`file` is one of three source types for images in the Claude Messages API, alongside `base64` and `url`. It references an image that was uploaded through the Files API. The upload happens first, and the image content block in the Messages API request then refers to that uploaded image instead of carrying encoded data or giving a web address.